Stopping a Claude API request before it completes works the same way for streamed and non-streamed calls in the beta Anthropic Rust SDK. A stream from `client.messages().create_stream(params)` that has delivered only part of its events can be canceled, and so can a pending `client.messages().create(params)` call. In both cases the program cancels the unfinished request by dropping it.